**How to allow `--nested-model-access` on a self-hosted Claude Code runner with a forced login**

Use these steps when `claude -p` commands inside a self-hosted runner's sessions need the `--nested-model-access` flag, and the host's managed settings force a login. A forced login here means that `forceLoginOrgUUID` is set, or that `forceLoginMethod` is `"claudeai"`. The setting that permits the flag on such a host is `allowNestedModelAccessUnderForceLogin`, a Boolean that is unset by default.

1. **Check the version.** The key requires Claude Code v2.1.327 or later.
2. **Confirm that the machine is a runner host.** Any program on the machine can pose as the runner. Once the key is `true`, `forceLoginOrgUUID` and `forceLoginMethod` aren't a security boundary, so the key belongs on runner hosts only.
3. **Choose the location.** The key is managed-only. Put it in the MDM policy if the machine has one, and otherwise in a managed settings file. On a machine whose settings come from a `policyHelper`, put it in the helper's output.
4. **Avoid the two places that have no effect.** Claude Code ignores the key in server-managed settings and in the HKCU registry.
5. **Add the key.** For a host that restricts login to one organization, `managed-settings.json` looks like this, with your organization's UUID in place of the placeholder:

```json
{
  "forceLoginOrgUUID": "xxxxxxxx-xxxx-xxxx-xxxx-xxxxxxxxxxxx",
  "allowNestedModelAccessUnderForceLogin": true
}
```